The Claude for Nonprofits Team plan is Anthropic's plan for nonprofit organizations purchasing 2 to 150 seats, with a minimum of 2 seats. It has two prices. "Nonprofit standard" costs $8 per user per month. "Nonprofit access" costs $3 per user per month and is for nonprofits based in low- or middle-income countries. Usage limits apply, the prices don't include applicable tax, and both prices and plans are subject to change at Anthropic's discretion.